Two comments sit in the code of a bakery's custom-cake ordering agent on Claude Opus 4.6. One says the last assistant turn must open with Claude's reasoning. The other says never to require a tool call, because it errors. The developer is dropping the fixed reasoning budget and asks whether either warning survives.

Both describe extended thinking (`thinking.type` set to `"enabled"`), and both change under adaptive thinking (`"adaptive"`) on the Claude API.

| Rule | Extended thinking | Adaptive thinking |
| --- | --- | --- |
| First block of the final assistant turn | A thinking block is required | Any block is allowed |
| Forced tool use | An error | Varies with the model |

The first comment can be deleted along with any check that enforces it. The second needs rewording, not removal: forced tool use, meaning a request that makes Claude call a tool, depends on the model, so confirm it for the one in use.